The team behind a code-review bot has a Google Kubernetes Engine (GKE) cluster that upgrades itself. They ask whether its version is new enough to host their agents, and whether those upgrades are safe.

Self-hosted Claude Managed Agents runs each session's shell and file tools in a sandbox pod, and on GKE the required Agent Sandbox controller comes from the Agent Sandbox add-on. Two version numbers decide the answer. The add-on needs at least GKE 1.35.2-gke.1269000. Before GKE 1.36.3-gke.1767000, an install uses the add-on's `v1alpha1` API, and an automatic GKE upgrade can break the sandboxes.

A cluster between those versions therefore meets the minimum but carries that risk. For a new install of the latest release, the team upgrades to 1.36.3-gke.1767000 or later if possible, and otherwise holds automatic upgrades.